**Who decides whether a RAG answer is correct**

End-to-End Accuracy, the share of questions that a retrieval augmented generation (RAG) pipeline answers correctly, needs a verdict on every generated answer. The Claude Cookbook's RAG guide assigns that job to a language model, which evaluates each answer in light of the question and its ground truth answer. This technique is called LLM-as-judge. An earlier recorded run, whose results the guide reports, relied on Claude 3 Haiku for generation and Claude 3.5 Sonnet for judging. The judge that the guide specifies for this metric is Claude Sonnet 5.5.